**Q: I always thought clearing OAuth in the MCP Inspector just deleted a local copy of the token. Does the authorization server hear about it?**

It does, by default behavior of the clear action. Clearing OAuth state in the MCP Inspector web client or TUI (terminal interface) also revokes the grant at the authorization server, following RFC 7009. To clear only the stored state, turn off that server's **Revoke tokens on clear** setting.

One exception applies even with the setting on: a grant is revoked only where the endpoint can be shown to belong to the issuer that minted it. A token bound to a different issuer is cleared without being revoked, and the Inspector reports that. The web client's confirmation says whether the grant will be revoked.